The ampersand was the culprit at a drone-survey firm. Its JSON library wrote `Trust & Safety` as `Trust \u0026 Safety`, and the recomputed hash of an Anthropic access record disagreed with the proof.

Claude Platform's Access Transparency transparency log, a beta feature served by the Compliance API, fixes the exact bytes of each leaf entry, the record that gets hashed into the log. Build one in three steps:

1. Pick the leaf version's fields from the event exactly as the Activity Feed serves it.
2. Serialize them under RFC 8785, the JSON Canonicalization Scheme: object keys sorted, no insignificant whitespace, minimal string escaping. A leaf contains no numbers anywhere.
3. Put the single schema-version byte, `0x01` or `0x02`, in front of the UTF-8 bytes.

With minimal escaping the department reads:

```json
"accessor_department":"Trust & Safety"
```

The firm needs a serializer that follows RFC 8785, or one configured to emit the same bytes.